**I've shipped plenty of apps, and my embedding API and vector database do the math for me. Is there any point in learning the math behind RAG?**

Yes, for two practical reasons: it helps you work effectively with vector databases, and it helps you debug a retrieval-augmented generation (RAG) system that isn't returning the results you expect for Claude's prompt.

Three ideas cover the math. Normalization scales each embedding to a magnitude of 1.0 and is typically automatic in the embedding API. Cosine similarity is the cosine of the angle between two vectors, ranging from -1 to 1, with values near 1 meaning very similar. Cosine distance equals `1 - cosine similarity`, so values near 0 mean high similarity. Because those two scores point in opposite directions, interpreting a result depends on knowing which one you are looking at.